The output template of the change-request skill in Anthropic's Operations plugin is a markdown document. It opens with this header:

```markdown
## Change Request: [Title]
**Requester:** [Name] | **Date:** [Date] | **Priority:** [Critical/High/Medium/Low]
**Status:** Draft | Pending Approval | Approved | In Progress | Complete
```

Eight headed parts follow, in this order: Description, Business Justification, Impact Analysis, Risk Assessment, Implementation Plan, Communication Plan, Rollback Plan and Approvals Required.